**My logs show both `thinking_dropped` and `thinking_mismatch_allowed` with the same reason, `prefix_binding_mismatch`. What's the difference, and can I ignore the "allowed" one?**

Both need a fix in your code. In the Claude API's `input_transformations` array (beta header `thinking-binding-controls-2026-08-01`), the reason `prefix_binding_mismatch` says that the content before a thinking block isn't what the block recorded. The `type` tells you what happened to the block afterward:

- `thinking_dropped`: the API dropped it.
- `thinking_mismatch_allowed`: Claude read the block unchanged, and you're billed for it. This type shows up only on some models, and only when `thinking.block_binding.prefix_mismatch_behavior` is left unset.

"Allowed" describes the handling, while the mismatch underneath is identical. In either case, find what your code changed before the first listed block.